Resumable Messages, a beta feature of the Claude Messages API, restricts where certain requests are able to pause. For the following four kinds, a pause is possible only directly after a server tool call or a server tool result:

- requests sent to a model that can't continue an incomplete block
- requests that include a strict tool
- requests that set an output format
- some, though not all, requests that use `stop_sequences`